**Q: I'm new to M&A diligence and using Anthropic's corporate-legal plugin. I assumed a yellow finding just means "noted, nothing to do." Is that right?**

No, that describes green. When the house scheme is red/yellow/green, the diligence-issue-extraction skill in the claude-for-legal corporate-legal plugin uses yellow for an issue that needs attention but is solvable. Its examples are a consent that is required but likely obtainable, open source code that requires remediation, and employment classification risk, such as contractors who look like employees. Green is the level for items noted for the file: they are consistent with the reps (the representations made in the deal), and no action is needed beyond the rep.